**Q: We run Claude Desktop on 3P. When someone uses Auto mode, who actually looks at Claude's actions: our provider or something on the machine?**

Your model provider gets asked first. In Auto mode, a safety classifier reviews Claude's actions and blocks the ones it judges risky, and a session in Claude Desktop on 3P begins by requesting that review from your organization's model provider. The exception is a gateway on which server-side Auto mode checks are turned off. Whenever the provider doesn't review the session, Claude Code's built-in safety check handles the review instead. Be aware that the built-in check ends for all organizations. After that, Claude Desktop 19.9903.1 or later asks the provider for the review even where server-side Auto mode checks are off.